Suppose a Claude Enterprise MCP tunnel install had a wrong domain and a correct ID. It needs no new credentials and moves straight on to deployment of the fix. If the ID was wrong, the same shortcut is open only when the setup component never passed using a different tunnel's setup token, the correct tunnel's page has this install's connect token, and that page shows the install's unrevoked certificate authority (CA) fingerprint. Otherwise, the install goes through the stage of getting credentials for the correct tunnel.